Perfectly adjacent polling ranges can still leave holes in data collected from the Compliance API Activity Feed on Claude Platform. If a record becomes queryable only after the range containing its timestamp was read, the lower bound `created_at.gte` has already moved on, and subsequent ranges never include it. The fix is to read some time twice and discard repeats by activity `id`. That second look comes either from overlapping windows, where each new one reaches a few minutes into its predecessor, or from a periodic reconciliation pass over an older window.